Building an automation in n8n used to require understanding node types, connection logic and configuration options. A chat interface now takes on that job: the user states the automation in plain language, and Claude decides which nodes to use and how to put them together. The same chat also serves for debugging. A Claude customer case study describes this product as n8n's AI Workflow Builder, with prompts tailored to Claude Sonnet 4.5 at the time of writing.